During bug triage, Kenji keeps switching between a list of issues and the tracker where he updates them. He wants buttons on the list itself, and he wants to know whose account does the work when a teammate clicks one.

A Claude Code artifact, a live page published from a session to claude.ai, can offer controls that invoke MCP connector tools with side effects, such as posting a message or updating an issue. Kenji describes the control and names the connector from his claude.ai account in his prompt.

The action goes through the account of whoever selects the control. When his teammate Ana updates an issue from the page, the update uses Ana's account, not Kenji's.

Connector calls from artifacts need Claude Code v2.1.209 or later and a Pro, Max, Ultra, Team, or Enterprise plan.